**Q: I'm new to Tribe AI's Brand Voice plugin. When I ask it for a draft, what is it supposed to work out before it starts writing?**

The plugin's brand-voice-enforcement skill has Claude identify four things first. One is the content type, for example an email, presentation, proposal, social post or message. Another is the target audience, described by role, seniority, industry and company stage. The third is the key messages needed, meaning which of the brand's message pillars apply. The last is any specific requirements, such as length, format and tone overrides. This analysis is the first step of the skill's enforcement workflow.